**Freight tasks and the plugin that covers them**

Creating a freight booking, requesting a rate, reviewing a quote request or its pricing, tracking or browsing shipments, and searching logistics reference data are all named in one Claude marketplace entry. That entry belongs to Flexport, and the description of these capabilities is the claim made on the Flexport plugin's own marketplace listing.